The cloud browser in Claude, a beta browser on Anthropic's servers that is rolling out gradually on Pro, Max, and Ultra plans, can return to Claude's control without the user selecting a hand-back option. Control goes back by itself after a time limit, and also when the user closes the browser's panel. A user who doesn't want Claude to stay signed in to a site should therefore sign out first.